**We have a lighter Claude login path that skips offline access. If an already-linked user goes through it, do I lose the refresh token I've saved?**

No. When a user already has a sign-in connection (the lasting link made when they approved offline access) and then signs in with Claude without offline access, the connection and its tokens don't change. The tokens that belong to the connection come from the offline-access sign-in and from every refresh, and the lighter login doesn't end them.

A later sign-in that does include offline access works differently: it ends the earlier tokens, which is why you store only the newest refresh token. This describes sign-ins that ask only for sign-in scopes. Signing in with Claude is in beta and can change.